Cloud sessions and Claude Tag both put work into a new Claude Code cloud session: a cloud session runs the task in a fresh sandbox cloned from GitHub, and Claude Tag spawns one from an `@Claude` mention in a channel or thread. Claude Code channels, which are in research preview, behave differently. A channel delivers its event to the local session you already have open on your machine, and only while that session stays open.